Marcus teaches an evening electronics class and wants a finished project to show students what a gadget linked to Claude can look like. He would prefer something with personality over a plain status light.

Anthropic built such an example and published it in the GitHub repository anthropics/claude-desktop-buddy. It is a desk pet on ESP32 that lives off permission approvals and interaction with Claude. The pet sleeps when nothing is happening and wakes when sessions start. When an approval prompt is waiting, it gets visibly impatient, and the user can approve or deny right from the device.

The pet connects over BLE (Bluetooth Low Energy) to Claude for macOS or Windows. Marcus needs the desktop app in developer mode for his demonstration, because the BLE API is available only there. It is intended for makers and developers and isn't an officially supported product feature.